**Overrides and inherited values in workspace rate limits**

A workspace in a Claude Console organization can store its own rate limit values, called overrides. Any limit without an override is inherited from the organization. The Rate Limits API, which is part of the Admin API, reports these values at `/v1/organizations/workspaces/{workspace_id}/rate_limits`. By default that list endpoint returns overrides only. Adding the optional query parameter `include_inherited=true` makes a single request return all the limits that apply to the workspace. The parameter's default is `false`, and anything other than a boolean produces a 400 error.

The flag widens the response at two levels. The first is the rate limit group, a set of limits that covers a family of models or a category such as batch requests. The `data` array gains one entry for every group that both applies to the workspace and has an organization-level value, including groups where the workspace has overridden nothing. A model group counts as applying when the workspace can access at least one model in it.

The second level is the limiter type, such as `requests_per_minute`. Inside each entry, `limits[]` holds every limiter type for which the organization has a value on that group, together with any type the workspace overrides. No type is repeated. The stored override is shown where one exists, and the organization's value fills in elsewhere, so a single entry can hold both kinds.

The `source` field on each limit identifies the kind. A value marked `{"type": "workspace"}` is a stored override. A value marked `{"type": "organization"}` is inherited, and its `value` equals its `org_limit`, the organization-level figure for the same limiter.